**Aren't IP allowlisting and Tenant Restrictions in Claude Enterprise basically the same thing?**

They are two separate network-related controls. IP allowlisting is network-level access control that restricts Claude to IP ranges you have approved, so it governs where access can come from. Tenant Restrictions govern which Claude organizations can be reached: they prevent users from accessing unauthorized Claude organizations from your network. If your goal is to limit Claude Enterprise access to approved IP ranges, use IP allowlisting. To stop people on the company network from getting into a Claude organization that you haven't authorized, enforce Tenant Restrictions.